"Learn to work agentically," part of the Claude Academy course AI Fluency for Scientists (beta), points out a limit of chat: you direct every step, so the AI saves time only while you are there. It teaches how to hand over a whole workflow and how to know whether the result can be trusted. By its end, learners have a tested skill that does part of their work the way they would, and an agent that reports on their field every week.